After a config change, the email-sorting feature of a helpdesk product starts failing with 400 errors, while reply drafting works fine. The change added the same "run this in the US" line to every call. Sorting uses Claude Haiku 4.5 (`claude-haiku-4-5`), and drafting uses Claude Sonnet 4.6 (`claude-sonnet-4-6`).

The added line is `inference_geo="us"`. On Claude Platform on AWS, the `inference_geo` parameter picks the geography where inference runs, and only Claude 4.6 and later models support it. A request that sends it to an earlier model returns a 400 error, which explains why Claude Haiku 4.5 rejects the call and Claude Sonnet 4.6 accepts it.

The developer has two fixes. One is to drop `inference_geo` from the Claude Haiku 4.5 calls. The other is to move sorting to a Claude 4.6 or later model and keep the parameter, which brings the US geography's 1.1x pricing multiplier.